# Finding the data: inline value or reference?

In the `anthropic_beta_deployments` data source of the Anthropic Terraform provider (public beta), some attributes under `items.initial_events` hold material directly and others only point to it. Initial events are the events sent to each session immediately after creation. This guide shows which read-only path to consult for a rubric or a document.

## Grading rubrics

A rubric says how to grade the outcome of a `user_define_outcome` event. It is either text or a file reference, under `items.initial_events.user_define_outcome.rubric`.

- **If the rubric is text,** read `text.content`. It may be written as plain text or as markdown, and the grader handles it as freeform text.
- **If the rubric is a file,** read `file.file_id`, which identifies the rubric file.

## Documents in a user message

A document's data is described under `items.initial_events.user_message.content.document.source`, which has four variants: `base64`, `file`, `text` and `url`.

- **For encoded data,** read `base64.data`, the Base64-encoded document data, together with `base64.media_type`, the document's MIME type, for example "application/pdf".
- **For plain text,** read `text.data`.
- **For an upload,** read `file.file_id`, the ID of a previously uploaded file.
- **For a link,** read `url.url`, the URL of the document to fetch.

## A naming difference

Inline text goes by different names in the two places. A text rubric is stored in `content`, while a plain-text document is stored in `data`. The file variants match, since both use `file_id`.